**Separating standing instructions from the task of each run**

A bike-share operator has a Claude Managed Agents agent that writes summaries, and wants a recurring job that always opens with the same request about station outages. The developer first considers pasting that request into the agent's system prompt.

A deployment file for `ant apply` (Anthropic's `ant` CLI, 2.18.0 or later) has a place for it. In a file such as `deployments/nightly.md`, the frontmatter is the deployment create body and the Markdown body is the message that starts each run. Other resources are referenced by path, relative to this file, and `ant apply` fills in their IDs. This excerpt shows just those two references:

```markdown
---
agent: ../agents/summarizer.md
environment_id: ../environments/cloud.yaml
---

Summarize the station outages since the last run.
```

In an agent file, by contrast, the Markdown body is the system prompt.